**Claude apps gateway login worked on my laptop. Put it behind an ALB, now login fails. What did I miss?**

Check `public_url`. When it still points at the local address or at the inner `http://` origin behind the load balancer, the gateway hands your identity provider (IdP) the wrong `redirect_uri`, the address the IdP sends the browser back to after sign-in.

Two changes fix it. In `gateway.yaml`, set `listen.public_url` to the external `https://` origin that developers use to reach the gateway through the ALB. Then register `<public_url>/oauth/callback` as the redirect URI on the gateway's OAuth application in the IdP, with `<public_url>` replaced by that same external origin.